Lessons in a language-learning app need narrated audio, and an agent requests each clip from the app's own rendering service. The developer sees clips produced strictly one after another even when several subagents ask at once, and wonders how long a single render may take.

Both questions concern the session tool runner, the helper in the Python, TypeScript and Go SDKs that executes custom tool calls for Claude Managed Agents. A custom tool is one that your application runs instead of Anthropic.

Each call gets 325 seconds. In Go, `ToolTimeout` changes that limit. For longer calls in a client that real users depend on, start from the "Reference: Custom Tool Loop" pattern, which exists in Python and TypeScript.

The runner also handles calls one at a time. With async tools or subagents, raise `max_concurrent_calls`, provided that your tools can overlap. Independent audio renders would qualify.